**How do I know which prompt additions my agent needs?**

*There's plenty of suggested system prompt text for Claude Fable 5.2. I don't want bloat. How do I pick?*

Let observed behavior decide. Run your longest agentic tasks on Claude Fable 5.2 first, and note where the model:

- stops early
- asks for approvals it doesn't need
- goes quiet
- delegates more than the task needs
- adds to existing code where you wanted it restructured

Then address only the behaviors you saw, one at a time, measuring each change's effect and token cost on your own tasks. Make system prompt changes in new conversations only: resuming a stored conversation after changing `system` can fail the prefix check, which on Claude Fable 5.2 returns a 400 error.